**`claude -p` and subagent retries on Vertex and Foundry**

`claude -p` runs and subagents in Claude Code gained better recovery on Vertex and Foundry in version 2.1.339 (December 7, 2026). The improvement concerns a response that a server error cuts off. In that situation, both began waiting between retries, and both began retrying up to the retry limit.